"My app can fetch one team when I give it an ID, so why does showing all of them need something else?" asks an intern who is building a dashboard for a hotel's front desks on Zoom Phone. The answer is in `granular-scopes.md`, the OAuth scopes reference of the partner-built Zoom plugin in anthropics/knowledge-work-plugins. Granular scopes are permission strings tied to API endpoints, and these two endpoints have different ones.

The endpoint "List group call pickup objects" needs one of these:

```
phone:read:list_call_pickup_groups:admin
phone:read:list_call_pickup_groups:master
```

The endpoint "Get call pickup group by ID" uses `phone:read:call_pickup_group:admin` or `phone:read:call_pickup_group:master`. Both start with `phone:read`, but the listing scope has a `list_` prefix and the plural `groups`. A dashboard that lists every call pickup group and then opens one by ID calls both endpoints, so the intern requests both scopes.